**Where a registered tool's details show up on the wire**

The name, title, description and input schema written for a tool come back to the client when it asks an MCP server for its tools. Take this registration from the quickstart server for Claude, in JavaScript with the MCP TypeScript SDK:

```js
server.registerTool(
  'roll_dice',
  {
    title: 'Roll dice',
    description: 'Roll `count` dice with `sides` sides each. Returns each roll and the total.',
    inputSchema: {
      sides: z.number().int().min(2).max(100).describe('Number of sides per die (2-100)'),
      count: z.number().int().min(1).max(10).default(1).describe('How many dice to roll (1-10)'),
    },
  },
  // handler
);
```

Those values appear as `name`, `title`, `description` and `inputSchema` inside a `tools` array, in the JSON-RPC result on the `data` line of a single `event: message` server-sent event. That event is the answer to `tools/list`.